An engineer retiring a sales-forecasting tool sends a request to unhook its workspace from the company's Amazon S3 bucket and gets back `workspace_policy_violation`. He adds a retry loop, and every attempt fails the same way.

His Claude Admin API request sets `inference_data_privacy.safeguards_storage` to type `internal` and `inference_data_privacy.human_review` to type `enabled`, the usual detach for customer-owned storage under Enterprise Frontier Safeguards (EFS, in beta). For a workspace that keeps Sealed Safety Data, Anthropic refuses that request when the organization's policy sets either of two requirements:

- customer-owned storage must be used, or
- Anthropic Human Review must be off.

The request conflicts with either rule, since it moves storage away from the bucket and turns review on. Retrying leaves the conflict in place. The organization's policy has to be changed first, and then the request can be sent again.